A desktop AI assistant built by a small team connects to a dozen MCP servers at launch, some offering long catalogs of agent instructions. The lead developer fears slow startup, because he expects one extra request per item before he can show an approval screen.

SEP-2640, the MCP Skills Extension proposal (created 2026-04-23), avoids that cost. A skill is a directory with a `SKILL.md`, and each `skills/list` entry is a complete manifest with verbatim `frontmatter` and the full `resources` set with digests. A host that pages through the listing once has what it needs to build its registry, present a skill for approval, bind that approval to the content, and verify every file it reads later.

No second round-trip per skill is required. The saving is largest for hosts like his, which connect to many servers or to servers with many skills.